**I mostly live in the terminal. Do I really have to write a Python script every time I want to work with an agent's memory store?**

No script is required. The `ant` CLI covers memory stores, the Claude Managed Agents feature (public beta) that keeps a workspace-scoped collection of small text documents across sessions. Its commands take this form, with the specific command in place of the dots:

```
ant beta:memory-stores ...
```

The name is written with a `beta:` prefix and a hyphen in `memory-stores`. That differs from the spelling elsewhere: the Python SDK uses `client.beta.memory_stores`, the TypeScript SDK uses `client.beta.memoryStores`, and raw HTTP requests go to `/v1/memory_stores`.